The AirOps AI Marketing Platform helps users amplify influential voices and channels, AirOps says in its Claude Marketplace listing. The company breaks this into three tasks: tracking where creator and social content is most impactful for AI discovery, discovering new areas for investment, and managing partnerships. The platform is listed as powered by Claude.